# What a fallback credit token is: lifetime, scope, and state

In the Claude Platform's fallback credit beta, a refusal can include a value in `stop_details.fallback_credit_token`. Sending that token on a retry with another model avoids paying to cache the conversation a second time. Three limits govern it.

The first is time: the token is good for 5 minutes, counted from the refusal. The second is scope: on the Claude API, it belongs to the organization and workspace that received the refusal. The third is use count: within its lifetime it can be used any number of times, unless it came from a message thread, which allows one use. Crossing a limit yields a 400 error or one of the outcome reasons `expired`, `wrong_organization`, and `wrong_workspace`.

Apart from message threads, the token is stateless, meaning the API keeps no record of it. There is no endpoint for inspecting a token and none for revoking one. Token counting rejects the field, so it has to be left out of those requests.

Message threads follow tighter rules. The single-use token can't be redeemed by a continue request. The retry must either create a thread or use no thread, and it must carry the whole conversation together with the `system` and `tools` in effect. A failure such as a timeout can consume the token silently.

Scope is defined differently on some clouds. Amazon Bedrock and Claude Models on Google Cloud (Google managed) have no workspaces, so they tie the token to the caller identity. There it redeems only with the unchanged request and only on the issuing platform. Microsoft Foundry uses organization and workspace, like the Claude API.